**Which event fields an alert should forward**

Claude's last message is part of what an alert script can receive in a Claude Desktop SSH remote session, which is the reason to pass along only the fields that an alert requires. The Claude Code engine launches the script on the host under the SSH user's account and writes JSON to its standard input, including fields like `cwd`, `session_id`, and `hook_event_name`. The hook event that adds the last message is `Stop`.